**A module that calls the Claude API and other HTTP services**

Some Python modules configure the `anthropic` SDK with `httpx` objects and also use `httpx` to talk to unrelated services. On upgrading to `anthropic` 1.x, the unrelated calls can be left alone. What changes is each timeout, transport or client destined for the SDK, since 1.x expects those from `httpx2`, its fork-based HTTP layer. The module ends up with two imports, `import httpx` and `import httpx2`, and a line such as `transport=httpx.HTTPTransport(retries=1)` in the SDK setup becomes `transport=httpx2.HTTPTransport(retries=1)`.